**What's the right handoff for a URL that a custom tool generates?**

*Our custom tool looks up a product and returns its spec sheet URL. The next step is for the agent to read that page with web fetch. Claude Managed Agents, async tools. How should I wire this?*

Add a step on your side, because a URL in a custom tool's result might not count for web fetch as a URL that appeared in the session. When the agent must fetch it, do two things in this order:

1. Check that the spec sheet URL is one you expect.
2. Send the URL in a `user.message`.

The check comes before the message, so a URL that you don't expect doesn't get sent. This guidance is for sessions with async tools in Claude Managed Agents, which is in beta.